**`behavesAs` in Claude Desktop on third-party (3P)**

`behavesAs` is an optional field of an `inferenceModels` entry, the model picker's list in Claude Desktop on third-party (3P). It names the Claude model behind an ID that Claude Desktop can't identify, such as a gateway routing alias, and the picker then shows that model's **Effort** control. The field also affects context size. If sessions reach the model through an LLM gateway and the entry doesn't set `supports1m`, the unrecognized ID assumes the context window of the model that `behavesAs` names.